A career-changer named Deepak is teaching himself programming in the evenings. He uses Claude Code, the terminal coding tool from Anthropic, but worries that he finishes tasks without understanding much of what happened. He asks a friend whether the tool has any option built with teaching in mind.

It does. Version 1.0.81 of Claude Code released output styles, and that release included two new built-in output styles that the changelog describes as educational. Their names are "Explanatory" and "Learning". Because both are built in, Deepak does not have to write a style of his own to try them; he needs version 1.0.81 or later. The release note points to the documentation for output styles at this address:

```
https://code.claude.com/docs/en/output-styles
```